Bad news from the closing check of a Claude cost-reduction effort leaves a team holding fresh eval results and an unshipped candidate. Using those results to pick new prompt variants or new model and effort settings is the wrong next move. The right one is to state plainly that the joint confirm missed its gates and to report the best configuration that did pass its gates. The move to avoid has a simple description: re-searching on the confirm data.